The feedback component of the TinyFish plugin for Claude files structured feedback about TinyFish. It does this by creating a GitHub issue on the repository tinyfish-io/tinyfish-cookbook. The kinds of feedback it handles include bug reports, confusing setup steps, missing features, and a diagnostic report from doctor, the plugin component that diagnoses and repairs a TinyFish setup.